One span per request is what the beta Anthropic Rust SDK can contribute to your OpenTelemetry traces. The spans go to a tracer provider, and registering that provider is your application's job. Span emission also depends on a Cargo feature that you turn on yourself, named `opentelemetry-0_33`. For the setup steps, look up `telemetry` in the crate's reference at https://docs.rs/anthropic.